An internal help desk bot receives everything from "where is the printer" to tangled network faults. Its C# developer wrote a keyword classifier that guesses how much reasoning each question deserves, and it often guesses wrong. Adaptive thinking on the Claude API covers this need: the model decides dynamically when to think and how much. It is the recommended mode for Claude 4.6+ models, namely Fable / Mythos 5/5.1/5.2, Opus 4.6+ and Sonnet 4.6+.

In the Anthropic C# SDK the mode is `ThinkingConfigAdaptive`, from `Anthropic.Models.Messages`. With `client` as an `AnthropicClient`:

```csharp
var response = await client.Messages.Create(new MessageCreateParams
{
    Model = "claude-opus-5-6",
    MaxTokens = 16000,
    Thinking = new ThinkingConfigAdaptive { Display = Display.Summarized },
    Messages = [new UserMessageParam { Content = "Why does the VPN drop every hour?" }],
});
```

The `Display` setting additionally asks for summarized thinking text. Claude Opus 5.6 sizes its thinking per question, so the classifier can be deleted.